**Does the API reference skill in the Redocly plugin only handle OpenAPI?**

No. The `redocly-api-docs` skill in the Redocly plugin for Claude covers rendering four kinds of API description: OpenAPI, AsyncAPI, GraphQL and SOAP (WSDL). It is used when adding or changing API reference docs in a Redocly project. Beyond rendering the description, the skill deals with the reference's URL, its place in the sidebar or navbar, and code samples. A team adding a GraphQL reference and deciding where it appears in the site navigation, for example, would be doing work that this skill covers.